What a vault holds is visible to read-only callers on Claude Models on Google Cloud (Anthropic managed), although the secret fields of each credential are always left out of responses. Such a caller can list the entries through `GET /v1/vaults/{vault_id}/credentials` and read one through `GET /v1/vaults/{vault_id}/credentials/{credential_id}`. Google Cloud IAM authorizes both requests with `vaults.get`, and that permission is part of the predefined role `roles/claude.viewer`.